**`agent_toolset_20260401` configured for a read-only worker**

`agent_toolset_20260401` is the toolset type listed in an agent's `tools` in Claude Managed Agents (beta). For a research worker, its `default_config` sets `"enabled": False`, which leaves tools off unless `configs` names them, together with a `permission_policy` of `auto`. The `configs` list then switches on file reading (`read`), file search (`glob`, `grep`) and web access (`web_fetch`, `web_search`). The Python argument to `client.beta.agents.create` is:

```python
tools=[{
    "type": "agent_toolset_20260401",
    "default_config": {"enabled": False, "permission_policy": {"type": "auto"}},
    "configs": [{"name": n, "enabled": True} for n in ("read", "glob", "grep", "web_fetch", "web_search")],
}]
```